**The scan check in a Plugins API pipeline**

The scan check is one routine that a Claude Enterprise Plugins API release pipeline uses both in its one-time setup and for every new build. It reads the version:

```
GET /v1/organizations/plugins/{plugin_id}/versions/{version}
```

A `content_scan` of `null` ends the check at once. Otherwise the pipeline reads the version again at 30-second intervals until `content_scan.status` stops being `processing`. Scans mostly complete in about 1–2 minutes. The API imposes no time limit, so the pipeline must stop on a deadline it sets itself, such as 15 minutes.